A site supervisor walks a half-finished apartment block and dictates defects into a construction punch-list app. The app greys out its input until the agent replies, so the supervisor stands waiting in every room.

That lock is mostly unnecessary. Claude Managed Agents queues user events on the server and processes them in order, so the app can send the next `user.message` to `POST /v1/sessions/{id}/events` before the previous one has been answered.

Two states are exceptions. At `stop_reason: requires_action`, a call is waiting on the client, and at `budget_reached`, the session is paused at its spending cap. In both, a `user.message` returns a 400. One nuance applies to the first: with async tools, a session waiting on the client usually accepts the message. The app can keep its input open and hold new dictation only in those states.